# Flashcards: MCP tunnel certificates and setup in Claude Enterprise

These cards cover the tunnel stack, the software deployed for an MCP tunnel in Claude Enterprise. CA stands for certificate authority. "Your own certificates" means that you create the CA and, optionally, the server certificate, instead of using a setup token.

**Front:** Which part of the tunnel stack is the server certificate for?
**Back:** The stack's proxy.

**Front:** Who can be responsible for issuing and renewing that server certificate?
**Back:** The stack's setup component or you. The setup component does it under the setup token and "your own CA" options, and you do it under "your own server certificate".

**Front:** Two clusters should use the same CA. Can a setup token arrange that?
**Back:** No. A setup token doesn't allow several clusters to share one CA, so this calls for your own certificates.

**Front:** Name the two setup paths for a new install.
**Back:** Helm and Docker Compose.

**Front:** A team deploys with Argo CD. Which setup path does it follow?
**Back:** The Helm path, which covers Helm, Argo CD, `kubectl apply` and Kustomize.

**Front:** What does the Docker Compose path deploy on?
**Back:** A Linux host.

**Front:** How does the availability of your own certificates compare with the availability of MCP tunnels?
**Back:** They match. Your own certificates have the same availability as MCP tunnels.